A wine importer's developer maintains the connection pooler herself, and long ago gave the agents' database user its own pooling setting. She wants to keep the pooler in place but stop it from running in transaction mode before upgrading her label-translation agents.

Session mode is the option in self-hosted Claude Managed Agents 0.20.0 upgrades that keeps PgBouncer. First allow 29 connections per server on Docker Compose or 58 on Kubernetes, in the database and any pool. Then set `pool_mode` to `session` in `pgbouncer.ini`, or in your provider's settings. Include any override for your database or user, such as her per-user setting.

Because she runs PgBouncer herself, she next stops it with its `SHUTDOWN` command and starts it again. Reloading it instead would mean restarting the servers right after the change. Requests can fail during the switch, so a quiet time is best. A test session confirms the result.